**`strictPluginOnlyCustomization` from parent settings**

`strictPluginOnlyCustomization` makes Claude Code ignore the developer's own customization, protective hooks included. It passes the filter that Claude Code applies to parent settings, the settings supplied by a launching app such as Claude Desktop, an Agent SDK application, or an IDE extension. None of the five `allowManaged*Only` locks blocks it, so administrators can't use them to keep a host from setting this key.